Lucía, a front-end designer who recently started coding with Claude, knows the wheel feels wrong but has no idea what number would feel right. Guessing values for an environment variable one after another is tedious.

Claude Code offers a way to tune by feel. In fullscreen rendering, the research-preview mode that handles scrolling inside the app, she runs `/scroll-speed` and a dialog opens. Scrolling while it is open lets her feel each change immediately. The keys are:

* `←` and `→` adjust the speed.
* `r` resets to the auto-detected default.
* `Enter` saves.

The dialog moves in whole numbers up to 10. On terminals that support finer control, it adds quarter steps down to 0.25. One exception applies to where she works: `/scroll-speed` isn't available in the JetBrains IDE terminal.